**Q: Checking my memory on Word's XML: tracked insertions are `<w:ins>` and tracked deletions are `<w:del>`, correct?**

Correct. The docx skill in Anthropic's claude-agent-sdk-demos repository states that tracked changes in a .docx file use `<w:ins>` tags for insertions and `<w:del>` tags for deletions. Its examples also show a difference in how the text is wrapped. Deleted text sits in `<w:delText>` inside a `<w:r>` element, known as a run, while normal or inserted text sits in `<w:t>`. This fragment from the skill's example deletes "30" and inserts "60":

```xml
<w:del><w:r><w:delText>30</w:delText></w:r></w:del><w:ins><w:r><w:t>60</w:t></w:r></w:ins>
```

Both halves contain a run, but only the deleted half uses `<w:delText>`.